**Q: How do I block one model version in Claude Code and leave everything else alone?**

Use the `deniedModels` managed setting, which requires Claude Code v2.1.283 or later. Any model you list there is blocked even when the `availableModels` allowlist permits it. This example allows Opus and Sonnet models but blocks Opus 5.5:

```json
{
  "availableModels": ["opus", "sonnet"],
  "deniedModels": ["claude-opus-5-5"]
}
```

The single entry covers Opus 5.5 in every spelling, including dated and provider-specific IDs. You don't need an allowlist at all, since `deniedModels` also works by itself. It blocks only what its entries cover, so a release that no entry blocks stays permitted.